**How to prepare a budget and timeline for a Claude Opus 5 integration**

A team that intends to keep Claude Opus 5 in production for some time needs three things settled: which identifier to call, what the calls cost, and how long the model stays available. Claude Platform has a page for each.

1. **Settle the identifier.** On the Claude API the model ID is `claude-opus-5`. Amazon Bedrock uses `anthropic.claude-opus-5`, and Amazon Bedrock (bedrock-runtime) uses `global.anthropic.claude-opus-5`. For an explanation of how model IDs, aliases and pinned snapshots work, read "Model IDs and versioning" at https://platform.claude.com/docs/en/about-claude/models/model-ids-and-versions before writing the value into configuration.

2. **Estimate the cost.** Claude Opus 5 has a base price of $5 per million input tokens (MTok) and $25 per million output tokens. Batch API requests are 50% off, and a prompt caching read on this model costs $0.50 / MTok. Cache read rates differ by model, so a comparison with another model needs that model's own figures. The complete price list, batch discounts and prompt caching rates included, is the Pricing page at https://platform.claude.com/docs/en/about-claude/pricing.

3. **Fix the time horizon.** Claude Opus 5 is a legacy model that is still available, with retirement not sooner than July 24, 2027. Consult "Model deprecations" at https://platform.claude.com/docs/en/about-claude/model-deprecations, where each Claude model's lifecycle status and retirement commitment is listed. If the application also calls other Claude models, the same page covers them.

With those three answers recorded, the team can weigh staying against migrating to Claude Opus 5.6, the current Opus model, priced at $4 / $20 per MTok for input and output.